A developer setting up calls to Claude Models on Google Cloud (Anthropic managed) may lack access to the Claude Console and still need to know which workspace to name in requests. In that case a colleague with Console access goes to **Settings > Workspaces**, copies the value that starts with `wrkspc_`, and passes it along. That value is the workspace ID.